Thousands of hobbyists rely on a beekeeping advisor built on Claude Sonnet 5.5, and its developer wants proof, from real traffic, of whether the app alters old messages before resending them.

Preserved thinking makes such edits matter: each `thinking` block's `signature` records the system prompt, tools and earlier messages, and the API checks them on replay. The safe production step is record-only. Send the preserved-thinking header, leave the field that takes `drop_block` or `error` unset, and log the `thinking_mismatch_allowed` entries. The model's input stays unchanged.

Do not ship the field yet. Every request carrying it is enforced, so every conversation that breaks today loses reasoning or fails at once. The header alone still gets a 400 where enforcement is the default: the 5.6 models, Claude Fable 5.2, Claude Mythos 5.2, and Claude Mythos 5.1 on the Claude API, Vertex and Foundry.